**How many entries does a second tunnel install add in claude.ai?**

None, for MCP servers that were added already. The count follows servers, so another install of an existing Claude Enterprise MCP tunnel reuses what is there. A server that has no entry yet gets an address made by joining its route name, the tunnel domain from the tunnel's page and its path. A route named `search` with the path `/mcp` on the domain `abc123.tunnel.anthropic.com` gives `https://search.abc123.tunnel.anthropic.com/mcp`. That address is the URL of the server's one custom connector.